**Annotated Request: Fine-Grained Tool Streaming in the Python SDK**

The request below uses Anthropic's Python SDK to turn on fine-grained tool streaming, which delivers a tool's input in fragments as Claude generates it and skips server-side buffering and JSON validation.

```python
import anthropic

client = anthropic.Anthropic()

with client.messages.stream(
    model="claude-sonnet-5-6",
    max_tokens=1024,
    tools=[
        {
            "name": "save_note",
            "description": "Save a note",
            "eager_input_streaming": True,
            "input_schema": {
                "type": "object",
                "properties": {"text": {"type": "string"}},
                "required": ["text"],
            },
        }
    ],
    messages=[{"role": "user", "content": "Save a long note about tide pools."}],
) as stream:
    for event in stream:
        if event.type == "content_block_delta" and event.delta.type == "input_json_delta":
            print(event.delta.partial_json, end="")
```

**`client.messages.stream`.** This call streams a Messages API response. The Messages API is the one API for which the feature's support is listed, and its status there is Available.

**`model`.** Nothing about the feature required `claude-sonnet-5-6`. Every Claude model offers fine-grained tool streaming, so the model can be chosen for other reasons.

**`eager_input_streaming`.** The field is optional and is set per user-defined tool. It needs a streaming request alongside it.

**`partial_json`.** Each `input_json_delta` event carries a string fragment. This loop only prints them. Code that runs the tool must concatenate the fragments, parse at `content_block_stop`, and guard that parse, because the result might be partial or invalid JSON.

**Data handling.** The feature's data handling terms list exactly one endpoint, `/v1/messages`. Its HIPAA status is Eligible, which means an application that needs HIPAA readiness can use the feature on that endpoint. Zero data retention is also Eligible, with restrictions that apply to Covered Models.